**Questions and answers about Claude Code Action**

**What is it?**
It is an action that brings Claude Code to GitHub pull requests and issues. The project, hosted at anthropics/claude-code-action, describes it as general-purpose and able both to answer questions and to implement code changes.

**Where does it execute?**
Execution happens entirely on your own GitHub runner. The Anthropic API calls that the action makes are sent to the provider you have chosen.

**Which providers and authentication methods are supported?**
There are four providers. The first is the Anthropic direct API, which can be used with either an API key or workload identity federation. The other three are Amazon Bedrock, Google Vertex AI and Microsoft Foundry.

**What can Claude access while the action runs?**
Claude has access to GitHub APIs and can perform file operations. The README calls this "Flexible Tool Access" and notes that additional tools can be enabled via configuration.

**Which license applies?**
The project uses the MIT License. The repository's LICENSE file has the details.

**Where are limits and security documented?**
The repository's Capabilities & Limitations document explains what Claude can and cannot do. Its Security document covers access control, permissions and commit signing, and its FAQ addresses common questions and troubleshooting.